# Five mistaken beliefs about streaming from Claude in Rust

Each claim below is wrong for the Claude API Rust SDK, and each correction follows it.

**"Streaming is only for interfaces that show text as it arrives."** Size also forces it. With the default timeout, a non-streaming `create()` call whose `max_tokens` exceeds 21,333 fails before the request is sent. Requests with larger limits belong on `create_stream()`, even when nothing is displayed.

**"A stream has to be read event by event."** The `try_next()` loop can be dropped. A program interested only in the finished message needs two lines, where `client` is the SDK client and `params` is the request:

```rust
let mut stream = client.messages().create_stream(params).accumulate().await?;
let message = stream.final_message().await?;
```

**"Live text and a complete message take two requests."** One is enough. Calling `accumulate()` has the stream put the final message together while it continues to yield events, so the same request serves a live display and later processing.

**"`accumulate()` can be attached after the await."** The order is part of correct use. The chain starts with `client.messages().create_stream(params)`, continues with `accumulate()`, and only then reaches `.await?`.

**"If the API fails midway, the SDK starts over and the caller never sees it."** After a stream starts, the SDK does not retry it. The failure reaches the caller as `anthropic::StreamError::Event`, the variant that stands for an API error in the middle of a stream, and its `kind()` method is available to the code that handles it.